Some Anthropic API features are closed to users of a HIPAA-ready API organization altogether: Anthropic's Business Associate Agreement (BAA) does not cover them, and those users cannot access them. This differs from features that can be used but simply lack BAA coverage. Among the features that are both uncovered and inaccessible are two betas, the Files API and the Skills API, along with the Batch API.